**Q: A newer version of the Claude model we run in production just came out. Is there a sensible checklist before we flip over?**

Yes. Test the newer Claude model in five steps before you switch:

1. Check whether the new model has data retention requirements. Some do, such as Claude Fable 5.2.
2. Work through its migration guide, since swapping only the model ID can produce errors.
3. Audit your prompts against the new model.
4. Sweep effort on it, meaning try several levels of the `effort` parameter. The default level and the amount of thinking per level can differ.
5. Compare its score and its cost per completed task with those of your current model.

The fifth step gives you the decision, because a newer model can raise or lower your cost per task.